A junior analyst reading a drug landscape report wants to check an efficacy number without scrolling to a bibliography and matching up footnotes.

The asset-comps writing style guide, in Anthropic's anthropics/life-sciences repository on GitHub, tells Claude to cite factual claims with inline markdown links. The words of the claim are themselves the link text, and the link points to the document that supports them:

```markdown
[descriptive claim text](source_url)
```

One of the guide's examples ties a drug's responder rate versus placebo to its PubMed record, where `<PMID>` stands for the PubMed ID:

```markdown
[Drug] achieved [X% responder rate vs Y% on placebo](https://pubmed.ncbi.nlm.nih.gov/<PMID>/)
```

The analyst can click the figure and land on the paper that reports it.